An engineering lead at a design agency reviews every plugin her developers want to add to Claude, and her first question is always who made it. One of her React developers had asked to use a plugin that helps interfaces feel quicker to respond, and she went looking for its provenance.

The plugin was Smooth UX, made by Thinh Le. In the Claude marketplace it is listed under two categories, Engineering and Code, and its developer tier is Verified. The marketplace explains that tier plainly: "Verified plugins come from developers whose identity Anthropic has verified." So the label told her that Anthropic had verified the identity of the developer behind Smooth UX. The statement concerns who the developer is, which was the question she had started with.